During a migration, a site reliability engineer left a redirect at the old token address and pointed it to a new cluster. Browsers follow it without trouble, but Claude's calls from Slack to the internal inventory API can no longer get a token. The new cluster also takes 15 seconds to answer after idle periods.

Both changes conflict with how Claude Tag's federated agent access talks to an authorization server. The token exchange, the request sent to the connection's **Token endpoint** to get an access token, is a form-encoded `POST`. It doesn't follow redirects, and it must complete within about 10 seconds (current behavior, may change).

The engineer needs the connected token endpoint URL to answer directly, to accept a form-encoded body, and to finish its response within about 10 seconds, including after idle periods.